A marine ecologist wants a short test of whether AI is improving at his kind of work, but he has stalled on inventing the tasks. Claude can write the first draft. Claude Academy's beta course "AI Fluency for Scientists" has learners start a personal benchmark in their course chat, where Claude already knows their work, with this prompt:

```
Based on what you know about my work, draft a five-item benchmark that would show whether AI is getting better at the things I care about. Make at least two items hard enough that you would probably fail them today.

For each item, write out a short made-up input in full, as text, and say what a passing answer looks like. Don't just describe the input, and don't rely on any file from me.
```

An input is the material that Claude works on. He gets five of them as complete text, each paired with its passing criteria and none depending on a file.